A protocol writer at a university hospital is drafting a Phase 2 drug trial and has typed two paragraphs about sorting side effects directly under the heading on classification. A colleague asks whether that is where they belong.

In the `FDA-Clinical-Protocol-Template.md` asset of the clinical-trial-protocol skill, in Anthropic's anthropics/healthcare GitHub repository, they do not belong there. Section 8.3.3, "Classification of an Adverse Event", carries the instruction "No text is to be entered in this section; rather it should be included under the relevant subheadings below." The discussion of how adverse events (AEs) will be classified goes under subheadings that include 8.3.3.1 Severity of Event and 8.3.3.2 Relationship to Study Intervention. The writer moves the paragraph on grading to 8.3.3.1, moves the paragraph on causality to 8.3.3.2, and leaves the 8.3.3 heading without text of its own.